"A person checks everything," a call-center supervisor says of his new AI tool, but he admits that agents almost never change what it suggests and nobody has measured its mistakes.

The default AI impact assessment template in the aia-generation skill (ai-governance-legal plugin, repository anthropics/claude-for-legal) has a place for both admissions. Section 4, Decision-making and oversight, rates human in the loop as Always, Nominally (rubber-stamp risk) or No. The skill treats a reviewer who rarely changes the output as rubber-stamping. The section also records the override mechanism, any appeals or correction route for affected parties, and a named owner.

Section 5, Accuracy and bias, marks the error rate as known, estimated or untested. It describes the failure mode, meaning whether errors are surfaced, logged and corrected, and states whether bias testing was done, not done or not applicable.